**Q: What is Devin, and what do companies actually use it for?**

Devin is an autonomous AI software engineer that Cognition built in early 2024, at a time when the basic mechanics of an agent barely held together. It takes on the work that engineers never quite get to: codebase migrations, the backlog of bugs, and features that keep slipping. Cognition's customers range from high-growth startups to Fortune 500 companies, which sets a high bar. Code written by Devin has to be reliable and production-ready, because a small bug introduced quietly can cause real problems downstream.